**Q: Do Cowork projects need a particular app version? I haven't updated Claude Desktop in ages.**

Update first. Projects in Claude Cowork, the workspaces that group related tasks with their own files, context, instructions, and memory, require the latest version of Claude Desktop. An old installation doesn't meet that requirement.

Go to claude.com/download, which is the address for both a first-time download and an update of an existing installation. Once you're on the latest version, look for Projects in the left navigation panel to create your first one.